**Verbatim quotes rule in deposition-prep**

The deposition-prep skill in Anthropic's litigation-legal plugin states that "Verbatim quotes from the record must be verbatim." Claude is told never to put quotation marks around words attributed to opposing counsel, the witness, another deponent, the court or any record document unless it has the exact passage in front of it and can cite to it. The skill's reason concerns impeachment, the confrontation of a witness with a prior statement: an invented prior statement destroys the impeachment the moment the witness disavows it and the transcript doesn't back it up.